After finishing setup, a solo practitioner named Elise wants to see where her areas of work were written down and how the areas she doesn't handle appear. She uses the ip-legal plugin from Anthropic's claude-for-legal repository, whose cold-start-interview skill writes a practice profile to `~/.claude/plugins/config/claude-for-legal/ip-legal/CLAUDE.md`. The skill tells Claude to record her selection in the `## IP practice profile` section, under `Practice area mix:`.

Elise picked "Patents (prosecution)" and nothing else. For that case the skill specifies a patent-prosecution practice profile with an explicit "N/A" on the other areas. It rules out a generic profile with placeholders in every section, so trademarks, copyright and the rest are marked as not applying to her practice.